A legal operations manager is gathering notes before her team configures several legal tools. She wants to sort her material into what gets entered once and what gets entered for each tool.

For Anthropic's claude-for-legal plugins, the dividing line is the shared company profile, a file the legal plugins read in common. It holds nine things: practice setting, company name, industry, what the company sells, size, jurisdictions, regulators, risk appetite and escalation names. The `/cold-start-interview` skill of the litigation-legal plugin is instructed not to ask these again if the profile exists at `~/.claude/plugins/config/claude-for-legal/company-profile.md`.

Plugin-specific questions stay with each plugin. These include playbook positions, review framework, house style and supervision model. Her list of regulators and jurisdictions therefore goes in once, while the team's house style is captured per plugin.